An agent that was paused after the backup, even by risk detection, is no longer paused once a self-hosted Claude Managed Agents database is restored from that backup. Going straight to the restore steps is appropriate only with certainty on two points: since the backup, no agent has been paused, and no sandbox has been force-stopped. With any doubt about either, the operator uses the procedure named "Keep a pause through a database restore."